When a new Claude Code plugin needs a slash command that a person runs directly, the plugin-dev guidance is to address its instructions to Claude: they are written FOR Claude rather than TO the user. The frontmatter at the top of its SKILL.md should carry `allowed-tools`, `argument-hint` and `description`. A component of this kind is called a user-invoked skill, and these requirements appear in Phase 5 (Component Implementation) of the `/plugin-dev:create-plugin` command.